# Code Review: A Python RAG Handler That Prompts Claude

The submitted function implements retrieval-augmented generation (RAG), in which relevant text is retrieved from a document and given to Claude as context. The helpers `chunk`, `model_a`, `model_b` and `db` are placeholders for the application's own code and belong to no SDK.

```python
def build_prompt(question, document):
    for text in chunk(document):
        db.store(model_a(text), text)
    best_chunk = db.closest(model_b(question))
    return question
```

**1. Preprocessing runs on every question.** Splitting the document into chunks, turning them into embeddings (lists of numbers) and storing those in the vector database should be done ahead of time. Move the loop out of this function. Only the query embedding, the search and the prompt construction wait for a user's question.

**2. Two embedding models are in use.** The chunks go through `model_a` and the question through `model_b`. The query should be run through the same embedding model as the chunks, and the resulting vector is what the database compares with its stored embeddings.

**3. The retrieved chunk is discarded.** The last step of RAG combines the question and the most relevant chunk into one prompt for Claude, so that the semantically similar text acts as context for an accurate response. This function returns the question alone.

The revision below follows the example prompt in Claude Academy's "Building with the Claude API" course: an instruction first, the question in `<user_question>` tags, and the chunk in `<report>` tags.

```python
def build_prompt(question):
    best_chunk = db.closest(model_a(question))
    return f"""Answer the user's question about the financial document.

<user_question>
{question}
</user_question>

<report>
{best_chunk}
</report>"""
```

The returned string is the prompt that the application sends to Claude.